# How to check length and range limits on tool blocks in the Claude Messages API

Several tool-related types in the Claude Messages API restrict their fields by length, pattern or numeric range. The steps below check three of them.

**Step 1: check a `ToolReferenceBlock`.** This block has `type: "tool_reference"` and names a tool in `tool_name`. Confirm that the name is 1 to 256 characters long and contains only letters, digits, underscores and hyphens. The pattern `^[a-zA-Z0-9_-]{1,256}$` tests both conditions.

**Step 2: check a generic `ToolUseBlock`.** The block has `type: "tool_use"`, an `id`, an `input` map, a `name` and a `caller` whose default is `{"type":"direct"}`. The `name` needs at least one character. The optional `toolset_name`, which gives the toolset family for a toolset member's tool_use, allows the same characters as `tool_name` through `^[a-zA-Z0-9_-]+$`, but its ceiling is 64 characters instead of 256.

**Step 3: check a `ComputerKeyInput`.** This input presses the key or key combination in its `text` string. Treat a missing `repeat` as 1, the default, and accept only values from 1 to 100.

```python
import re

def valid_tool_name(value):
    return re.fullmatch(r"[a-zA-Z0-9_-]{1,256}", value) is not None

def valid_toolset_name(value):
    if value is None:
        return True
    return re.fullmatch(r"[a-zA-Z0-9_-]{1,64}", value) is not None

def valid_repeat(value):
    return value is None or 1 <= value <= 100
```

With these functions, a 100-character string of letters passes as a `tool_name` and fails as a `toolset_name`.